`404` and `401` divide key problems between them on the Admin API `desktop_config` endpoint, which reads and replaces the Claude Desktop Enterprise Admin Console configuration. The endpoint returns `404` when the `x-api-key` header is missing or the key in it is malformed. It returns `401` when the key is unknown, deleted, disabled, or expired. Requests carry the key in this header, shown here as a curl option:

```bash
-H "x-api-key: $ANTHROPIC_ADMIN_KEY"
```